The owner of a podcast network, a ticketing business and an events venue wants one weekly digest of the Claude add-ons across all three. Each business has its own Claude organization, linked under one parent.

The Plugins API supports this through a `read:org_audit` or `read:compliance_org_data` key created for all linked organizations; the second scope grants reads while the Compliance API is on. The digest job adds `organization_id` to any `GET` request, once per business:

```
GET /v1/organizations/plugins?organization_id={organization_id}
x-api-key: <key>
anthropic-version: 2026-10-21
```

Each target organization must have access to the API, which is limited to Claude Enterprise and excludes Claude Console organizations and those with HIPAA readiness enabled. Writes do not accept `organization_id`, so this pattern cannot publish or delete plugins across the three businesses.